`$message->usage->outputTokens` reports how many tokens a streamed Claude reply generated, when read with the Anthropic PHP SDK. The property name is camelCase. `$message` is the final message returned by `MessageAccumulator`, which assembles the stream's events, so the value is read after accumulation and after confirming that the stream did not end early.

```php
$accumulator = MessageAccumulator::forMessages();
foreach ($stream as $event) {
    $accumulator->accumulate($event);
}
if (!$accumulator->isComplete()) {
    throw new RuntimeException('The stream ended early');
}
$message = $accumulator->message();
echo $message->usage->outputTokens, "\n";
```